A developer building an internal audit tool for an architecture firm saves Anthropic access events as indented JSON files so colleagues can read them. Hashing those files gives values that match nothing, although every field is correct.

Formatting is the cause. The Access Transparency transparency log, a beta feature that eligible customers read through the Claude Compliance API, hashes each event as a leaf containing canonical JSON under RFC 8785. Object keys are sorted, there is no insignificant whitespace, and string escaping is minimal. A served `{ "type": "anthropic_actor", "email_address": null }` becomes:

```json
{"email_address":null,"type":"anthropic_actor"}
```

In `"accessor_department":"Trust & Safety"`, the ampersand stays a literal character. No numbers appear anywhere in a leaf, and the integer `transparency_log_leaf_index` served on the event is not a leaf field. The readable files can remain for display, with a separate canonical serialization used for hashing.